A skill, as Anthropic describes it for Claude, is a document, often markdown, that contains instructions, constraints and domain knowledge. It is stored in a designated directory that Claude can access through simple file-reading tools. With skills, Claude can dynamically load the information it needs at runtime, progressively enhancing its context instead of loading everything upfront. This description comes from Anthropic's November 12, 2025 article "Improving frontend design through Skills".